**The sample key policy asks for a "compartment ID" and I don't have one. What did I miss?** *I'm setting up my own encryption key for Enterprise Frontier Safeguards on Claude Platform on AWS, and I figured I'd make the key before anything else.*

You started one step too early. The compartment ID in the sample key policy belongs to the workspace, so the workspace has to exist before you can fill in the policy. Create it first.

Next, create a customer-managed key in AWS KMS, in the same region as the workspace. Then register the key with Anthropic: in the Claude Console, open the Data retention page, select **Organization** at the top, and add it under **Encryption keys**. Enterprise Frontier Safeguards is in beta, and your own key is optional; a workspace without one uses an Anthropic-managed key.